# A subtask from start to finish

Every subtask in Anthropic's orchestration mode example for the Claude API begins as a string and is meant to end as structured JSON. The Python SDK version runs `claude-opus-5-6`, and its mode is toggled by mid-conversation system messages on the models and platforms that support them.

The string comes from a call to `Workflow`, the custom tool that divides a large task, runs the pieces as parallel agents and collects the results. Its only property, `subtasks`, is required and holds one prompt per independent piece:

```json
{"subtasks": ["Check how the parser handles empty input", "Check the cache eviction logic"]}
```

Each prompt goes to a subagent, which investigates with the `bash_20250124` tool. Two details shape that shell. First, commands launch without the API credentials:

```python
["env", "-u", "ANTHROPIC_API_KEY", "-u", "ANTHROPIC_AUTH_TOKEN", "bash", "--norc", "-c", command]
```

Here `--norc` keeps `~/.bashrc` from running, since that file could export the keys again. This is example code and provides no sandbox. Second, every call gets a new subshell, a simplification of the persistent session that the tool's contract describes. Production agents should use a long-lived shell so that directory, environment and the `restart` action work as documented.

The subtask closes with `report_findings`. The subagent is told to call it exactly once, after investigating, and the call ends its task. Both top-level inputs are required.

| Field | Content |
|---|---|
| `summary` | Two or three sentences of synthesis |
| `findings` | Array of objects |
| `findings[].claim` | The finding in one sentence |
| `findings[].evidence` | How it was verified: file, line or command output |
| `findings[].severity` | `high`, `medium`, `low` or `info` |

Each object in `findings` must include all three of `claim`, `evidence` and `severity`.